LexisNexis, Lonely Planet and Ricoh USA were among the enterprises that Anthropic named as adopters of Claude in its announcement of September 28, 2023. Anthropic said Claude had seen strong organic adoption from such companies since it announced its integration with Amazon Bedrock in April. Amazon Bedrock is a fully managed service that gives Amazon Web Services customers secure cloud access to foundation models.